When a Zoom integration leaves the deprecated JWT method, its code stops signing a token and starts fetching one through Server-to-Server OAuth. The old line signed a payload with the API secret:

```javascript
const token = jwt.sign(payload, apiSecret);
```

Its replacement is an awaited call:

```javascript
const token = await getServerToServerToken();
```

Both lines assign to `token`. The before-and-after pair appears in the JWT migration example of the Zoom plugin's REST API authentication guide, in Anthropic's knowledge-work-plugins repository, where they are labeled OLD and NEW.